A law student choosing a career path wants to know how people who build AI for lawyers see the future of the profession. Max Junestrand, CEO of the legal technology company Legora, stated his view in Anthropic's customer story about Legora's use of Claude. He expects large change: "AI is becoming fundamental to how legal work gets done and will reshape how law firms and in-house teams operate." He also expects people to remain part of the strongest arrangement: "At Legora, we have a strong belief that humans alongside AI will outperform even the very best AI tools alone, and outperform humans without AI." Both statements are Junestrand's beliefs and predictions, not measured results. The story summarizes Legora's outlook as AI transforming legal practice with humans at the center.